Roster membership in Claude Managed Agents (beta) covers direct delegation only. The roster, `subagents.predefined_agents` in the `multiagent_20261001` block, names agents that the agent itself can hand tasks to. A workflow run, the server's background execution of a program that the agent wrote, does not consult that list. An existing agent becomes usable by a run once it is listed under `workflows`, as in this Python fragment with the entries elided:

```python
"workflows": {"type": "enabled", "predefined_agents": [...]}
```

The `multiagent_20261001` type is not accepted on Amazon Bedrock, where only `coordinator` is available.